**Regexes patching up race results**

After each weekend, a cycling league's site sends free-text race reports to Claude and stores rider, category, placing and time in a database. The parser has grown a stack of regular expressions: one strips a chatty first line, another renames `position` to `placing`, and a third retries when a field goes missing.

Structured Outputs in the Claude API address this problem at the request. The developer uses `output_config.format`, which enforces a schema on the output. She defines the four fields as a schema, supplies it through `output_config.format`, and drops the clean-up code that was guessing at the shape.

One mechanism is worth knowing before launch: the feature involves grammar compilation and caching. She looks at how those two behave when she plans how many distinct schemas the site will send.